**TASKS.md in the productivity plugin**

`TASKS.md` is the markdown task list at the center of task management in Anthropic's productivity plugin, part of the knowledge-work-plugins repository. According to the plugin's README, Claude reads the file, writes to it and executes against it. Users add tasks by describing them in natural language. Claude then tracks the status of each task, triages items that have gone stale, and syncs the list with external tools.